Creating an Excel file and manipulating it afterward are both tasks assigned to the xlsx skill whenever Claude builds a financial data pack under Anthropic's Investment Banking plugin. The assignment holds for the whole workflow, not for a single step. It comes from datapack-builder, the skill in the anthropics/financial-services repository that turns CIMs (Confidential Information Memorandums), offering memorandums and SEC filings into workbooks for investment committees, and which flags this instruction as Important.